**Q: Claude Startups API credit: how much, and does it recur?**

It is $1,000, and it does not recur. In the benefit expansion announced on October 6, 2026, Anthropic said Claude Startups members can get a one-time $1,000 credit. The credit is for the first-party Claude API through the Claude Console. It is a separate benefit from the others in that expansion, which include a free year of the Claude Team plan for companies new to Team, up to $45,000 in discounts and credits from partners, and virtual office hours with Anthropic's Applied AI team.